**Which setting tells Claude Desktop what AWS region to use for Bedrock? I see two with "region" in the name.**

Use `inferenceBedrockRegion`. In Claude Desktop on 3P, this managed-configuration key is a string, appears in the app as "AWS region", and sets the AWS region for the Bedrock runtime endpoint. It has been supported since version 1.2581.0 and also works with the Admin Console.

The other key, `inferenceBedrockSsoRegion` ("AWS SSO region"), serves a different purpose. It names the IAM Identity Center home region and belongs to the group of settings for in-app AWS sign-in.